**Q: Where does Anthropic spell out the settings I can put at the top of a Claude Code slash command file?**

Look in the GitHub repository anthropics/claude-plugins-official, inside the plugin-dev plugin. Its command-development skill, which gives guidance on creating Claude Code slash commands, includes a reference file named frontmatter-reference.md:

```
plugins/plugin-dev/skills/command-development/references/frontmatter-reference.md
```

The settings you mean are called YAML frontmatter: optional metadata at the start of a command file. The reference calls itself a "Complete reference for YAML frontmatter fields in slash commands." It specifies fields including `description`, `allowed-tools`, `model` and `argument-hint`, and for each one it states the type, whether it is required, its default and its purpose, followed by examples and best practices.